A developer runs a model gateway that sells Claude API access to startups, and its dashboard shows how large a conversation is before the next message goes out. For long chats that include Claude's thinking, the figure looks too low. She had labeled message requests with the customer but treated the size check as anonymous.

Her customers have `passthrough` user profiles, the type for companies that buy API access from her, each with a `uprof_` ID. Going from such an ID to no ID, or to another one, can make the API drop earlier thinking blocks. Token counting is affected as well, since the count can omit those blocks. She should put the conversation's `uprof_` ID in the `anthropic-user-profile-id` header on token counting requests, exactly as she does on Messages requests. Adding the header in her gateway's shared client wrapper covers both request types.